Oleg maintains developer tooling for an organization with many engineers using Claude Code, Anthropic's coding agent. The company has internal rules about which tools and files development software may touch, and he doesn't want to rely on each engineer configuring things correctly.

Managed policy settings handle this centrally. They are among the admin controls that Anthropic announced for Claude business plans on August 20, 2025. Admins deploy settings across all Claude Code users and enforce them, so that the configuration matches internal policies. The settings include tool permissions, file access restrictions and MCP server configurations. Oleg can express the company's rules in these settings and have an admin deploy them to every Claude Code user in the organization.